Every week Hana, a virtual assistant for a sourdough-baking instructor, handles the messages that go to students: one announcement email, a welcome series for newcomers and a regular bulletin. The business runs on Kajabi, and she wants Claude's help getting the writing into place there.

Five tools in the Kajabi connector for Claude deal with email and newsletters. For the single email there is `create_broadcast`. For the welcome series, `create_sequence` makes the sequence and `add_sequence_email` adds an email to a sequence. For the bulletin, `create_newsletter` makes the newsletter and `create_newsletter_post` makes a post for it. The connector's listing in the Claude marketplace describes the email work as drafting broadcasts and sequences, so Hana can ask Claude to draft the broadcast and the welcome sequence directly inside Kajabi.